**So far my browser automation for Claude only handles page-load timeouts. What other failure paths tend to come up?**

Plan for four more. With the Claude API's browser use tool (`browser_toolset_20260801`), your executor, the code that runs each member tool such as `navigate` or `left_click`, commonly returns `is_error: true` in these cases:

- **A refused navigation scheme:** `Error: Navigation refused. Only http and https URLs are allowed.`
- **A stale or unknown element reference**, such as a `ref_3` that isn't on the current page.
- **A member that is disabled or not implemented:** `Error: javascript_exec is not enabled in this environment.`
- **A call skipped because an earlier one in the same turn failed:** `Not executed: an earlier action in this turn failed.`

Each result also echoes `"toolset_name": "browser"` and omits the `browser_state` block.